Where can you control which tool calls a Claude Managed Agents agent may run? Permission policies are offered on Amazon Bedrock, Claude Models on Google Cloud (Anthropic managed), Claude Platform on AWS, and the Claude API. Amazon Bedrock needs extra attention, because some of the behavior works differently there. None of the four platforms has the feature outside beta, and the beta header for it is `managed-agents-2026-04-01`.